An open-source maintainer knows his project needs a caching layer but has not settled how it should fit with the code already there. Anthropic's Feature Development Plugin provides the `code-architect` agent, whose purpose is to design feature architectures and implementation blueprints. It concentrates on five areas: codebase pattern analysis, architecture decisions, component design, the implementation roadmap, and data flow and build sequence. There are two ways to reach it. Within the seven-phase `/feature-dev` workflow, it is triggered automatically in Phase 4 (Architecture Design), where 2-3 of these agents work with different focuses such as minimal changes, clean architecture and pragmatic balance. He can also invoke it manually, for example with "Launch code-architect to design the caching layer".